Managing productivity and time blocking is the purpose that one Claude marketplace listing gives for connecting Claude to a user's tasks. In its own words, the listing says: "Allow Claude to assist you in managing your productivity and time blocking, by searching your current tasks, completing them, and general management of tasks in Todoist." The plugin described this way is Todoist, listed at claude.com/marketplace/plugins/todoist.